A freelance interior designer plans her projects with Claude for much of the day, and she keeps switching to another tab to check her bookings and look back at client calls. She wonders whether her scheduling service can be reached from the same conversation.

If that service is Calendly, it can. Calendly has a listing in the Claude marketplace, described as "Manage scheduling and access meeting recaps." The description covers both things she leaves Claude to do: handling her schedule and reviewing meetings that have already happened. To set it up, she opens the listing at claude.com/marketplace/plugins/calendly and selects "Add to Claude," which opens in a new tab. The listing says that once Calendly is in Claude, she can work with her scheduling and meetings through conversation, "all without leaving Claude."